**Q: I'm new to this. After installing the PlanetScale plugin for Claude, I think I can just ask in plain English to see my databases. Correct?**

Yes. Once the PlanetScale plugin from the Claude marketplace is installed, Claude accesses your PlanetScale resources through natural language. The plugin's listing suggests prompts like these for getting at your data:

- "List all databases in my PlanetScale organization"
- "Show the schema for the users table on the main branch"
- "Find the slowest queries hitting my production database"

The first lists what exists in your organization, the second inspects one table on a specific branch, and the third looks for slow queries on a production database.